Nine tools make up WeInc's Claude plugin for pointing a domain at an https page. Six of them have a domain in their name: `point_my_domain`, `connect_my_domain`, `disconnect_my_domain`, `my_domains`, `is_this_domain_free` and `is_my_domain_working`. The remaining three are `import_page`, `my_websites` and `publish_website`. Together they form the tool set of Domain for Anything by WeInc, listed in the Claude marketplace.